**Q: Presumably whoever has the most advanced AI ends up safest as agents spread?**

Not necessarily, according to Anthropic's guide "Zero Trust for AI Agents". The guide says the organizations best positioned for this shift "will not necessarily be the ones with the most advanced AI." It points to two other qualities. One is security fundamentals strong enough that AI-assisted scanning finds fewer bugs in the first place. The other is agent deployments that were "architected for breach from day one." In the guide's view, the best-positioned organizations will be those that have both.